**My webhook handler for Claude Managed Agents gets an event, but the session details aren't in it. I assumed the payload would include the whole session object. Is something misconfigured?**

Nothing is wrong with your setup. Webhook events in Claude Managed Agents (beta) give you the event `type` and the `id`, and they leave out the full object. Your handler is expected to retrieve the object directly with a `GET` call after the event arrives. On `session.updated`, for instance, you fetch the session to see its current properties.

Two reasons lie behind this design. A retried delivery cannot hand you stale data, because you read the object at the time you process the event. And every delivery stays small.